plan-payroll, a skill in Anthropic's Small Business plugin, tells Claude to connect its ranking of overdue invoices back to the cash forecast from Step 1. Claude is to show what gets collected inside the horizon, meaning the forecast window, and whether that amount actually closes the payroll gap. Where it does not, Claude is to say so. The skill's example is that "A reminder that pays in 45 days does nothing for a Friday run."